**A colleague told me that if a Claude API feature stores our data, Anthropic gets to train models on it. Is that how it works?**

That is mistaken. Anthropic commits that data retained for Claude API features is never used for model training without your express permission. A feature storing something does not amount to that permission.

The storage exists for a narrower reason. Some features necessarily hold data in order to operate, and in those cases Anthropic retains only what is technically required. The training commitment applies to that retained data, so using a feature that needs storage leaves the decision about training with you.